**The `model` block of `anthropic_beta_bedrock_agent`**

`model` selects the model for `anthropic_beta_bedrock_agent`, the Anthropic Terraform provider's resource for a Managed Agents agent on Amazon Bedrock. Its one required attribute is `id`, the inference profile ID of the model, for example `us.anthropic.claude-sonnet-5-5`. Only one attribute is optional: `effort`. The two remaining attributes, `inference_geo` and `speed`, are read-only and are not set in configuration.

```terraform
model = { id = "us.anthropic.claude-sonnet-5-5" }
```